A marketing-copy platform serves its clients from two Claude Platform organizations. Routing work is done in the first, so an admin proposes clicking accept on the agreement today and finishing the second organization next month.

That order is risky. Accepting the **Platform Zero Data Retention terms** too early can give zero data retention (ZDR) to end customers (the platform's own customers) who aren't eligible. A platform that offers ZDR from more than one organization must separate eligible traffic from other traffic in all of them before accepting. The reason is that acceptance in one linked organization can also turn on ZDR in the others.

The team finishes the separation in both organizations first. It then accepts the terms in each organization, unless the two are linked.